# Worked example: following a migration, then triaging what is left

A developer on a Team plan is about to start a long migration in Claude Code, and her lead wants to watch it without reading terminal output. She uses an artifact, which is a live web page that Claude Code publishes to claude.ai and updates in place. Artifacts are also available on Pro, Max, Ultra, and Enterprise plans.

Her first prompt asks Claude to keep the page current while the task runs:

```text
Turn this migration plan into a checklist artifact. Check items off as you complete them and add a note for anything you skip.
```

Before settling on its own palette, typography, and layout, Claude checks the project for an existing design system. The developer also wants one particular typeface, so she names it in a prompt; naming it in the design system would work too. Claude can load a Google Fonts typeface directly, and it inlines any other one as a `@font-face` data URI. Either way the typeface gets a fallback stack, so the checklist still renders if the font fails to load.

The page starts out private, so she shares it from the page header, and her lead follows along through the link.

Afterward, a pile of open issues needs ordering, and Claude has to learn the outcome. She asks for a page that works as a lightweight editor with an export control:

```text
Make a triage board artifact with each open issue as a draggable card across Now, Next, Later, and Cut columns. Add a "Copy as prompt" button that gives me the final ordering to paste back here.
```

She drags the cards, selects the button, and pastes the text into the terminal. The ordering is now part of the session instead of remaining on the page.